After a long lunch meeting, a mobile developer comes back to his terminal and cannot remember where his Claude Code session stood or what he had been working through.

The recap feature, added in Claude Code 2.1.108, addresses this moment: it provides context when you return to a session. He has three ways to work with it. The feature is configurable in `/config`. He can also ask for a recap by hand whenever he wants one:

```
/recap
```

The third option applies when telemetry is disabled. In 2.1.108, a user in that position could force the feature on with the `CLAUDE_CODE_ENABLE_AWAY_SUMMARY` environment variable. Version 2.1.110 later enabled session recap for users with telemetry disabled, with opt-out through `/config` or `CLAUDE_CODE_ENABLE_AWAY_SUMMARY=0`.